A developer who wants Claude to navigate webpages or operate a desktop from Python or TypeScript code can have the SDK route Claude's calls to a driver, the component that controls the browser or desktop. Requests for this go through the Messages API, whichever supported platform the application runs on. The status is beta everywhere, and support covers select models instead of the whole Claude lineup. The feature that does this work is the pair of browser and computer use SDK toolsets.